**How to tell whether tunnel certificate setup worked**

Look at the final line of output after you run `docker compose run` for the `setup` service in the deployment directory of a Claude Enterprise MCP tunnel. Anything other than the success message means that there is a setup error to correct. If you pasted an Owner's setup token, leave `data/` intact, fix the problem, and issue the same command again. The message to look for is identical whether you chose the "Setup token" option or the "Your own CA" option: `init completed successfully`.